Version 9.4 is the oldest release of Microsoft's OpenSSH client that Claude Desktop on Windows can connect through for SSH sessions. The version string must also contain `OpenSSH_for_Windows_`. To see whether your computer meets both conditions, open PowerShell and read the output of this command:

```powershell
ssh -V
```